Context that must outlast a single session has to be stored somewhere Claude can read it again later. On the Claude API, Claude does this by writing to a directory named `/memories` and reading from it in later sessions. Building the storage backend is the developer's responsibility. The Anthropic-provided tool for this cross-session persistence is the memory tool, and it is client-side, meaning that the developer's application executes its calls.